**Which query parameter narrows the files endpoint to a single Claude Managed Agents session?**

It is `scope_id`, and its value is the session ID. A GET request to `https://api.anthropic.com/v1/files?scope_id=$SESSION_ID` lists the files that the agent wrote to the `/mnt/session/outputs/` directory during that session. Three headers go with the call: `x-api-key`, `anthropic-version: 2026-10-21` and the Managed Agents beta header, `anthropic-beta: managed-agents-2026-04-01`. Run this listing first when you want to download what an agent produced.

```bash
curl "https://api.anthropic.com/v1/files?scope_id=$SESSION_ID" \
  -H "x-api-key: $ANTHROPIC_API_KEY" \
  -H "anthropic-version: 2026-10-21" \
  -H "anthropic-beta: managed-agents-2026-04-01"
```